# Scenario: an API upload meets a waiting plugin version

A Claude Enterprise organization has content scanning turned on. This claude.ai setting scans newly stored plugin versions, apart from some that claude.ai exempts, and reports the result in `content_scan`; unscanned versions show `null`. It is not offered with customer-managed encryption keys or zero data retention. The plugin here is organization-owned, unpinned and serving version A.

**An administrator saves version B in claude.ai.** In this case B waits: it is stored, and A remains served pending B's scan. An engineer reads the plugin through the Plugins API and sees `completed` with `pass`. That result belongs to A, because the plugin object reports only the served version's scan. B's result requires reading B:

```http
GET /v1/organizations/plugins/{plugin_id}/versions/{version}
```

**A pipeline uploads version C.** API uploads never wait, and on an unpinned plugin they are normally served at once. C becomes the served version while its scan runs in the background, with two consequences:

1. Members lose the plugin until C's `content_scan` is `completed` with `pass` or `warn`. Version A is not offered in the meantime.
2. B's wait is cancelled. Even if B's scan passes, B is served only if someone chooses it.

**What would have kept members on A.** The team could have pinned the plugin before uploading by choosing A with `POST /v1/organizations/plugins/{plugin_id}`. C would then have been stored and scanned without being served, ready for promotion after an acceptable result. That choice is permanent, since a pin cannot be undone, and a successful request to set the served version also cancels B's wait.